**Changing which workspaces a Claude API service account has**

Giving a service account a workspace is a `POST` to `/v1/organizations/service_accounts/{service_account_id}/workspaces`, and a `GET` on that path shows the account's workspaces. Taking one away adds the workspace's ID and switches method: `DELETE /v1/organizations/service_accounts/{service_account_id}/workspaces/{workspace_id}`. These calls refuse Admin API keys and need an OAuth access token scoped to `org:admin`, such as one from `ant auth login --scope org:admin` or a workload identity federation rule. Their names in the Claude API beta reference are Add Workspace To Service Account, List Workspaces For Service Account and Remove Workspace From Service Account.